A school district's sysadmin, Lena, has just installed Claude Desktop on her admin workstation so she can prepare settings for staff computers. The app opens on a login screen, and her instinct is to create an account so she can get to the preferences.

To build a configuration for deployment through MDM (device management tooling), she should not sign in or create an Anthropic account. She stays on the login screen and uses the menus:

1. Go to **Help → Troubleshooting → Enable Developer Mode**.
2. Go to **Developer → Configure Third-Party Inference…**, which opens the in-app configuration window.

On macOS these items are in the menu bar. On Windows and Linux they are in the application menu ☰ in the top-left of the login screen.